**"Key Vault Crypto Service Encryption User": name and scope for Claude CMEK**

"Key Vault Crypto Service Encryption User" is the Azure role that Anthropic's service principal, `anthropic-cmek-client-us`, receives during customer-managed encryption key (CMEK) setup for Claude. It lets the application read your key's metadata and use the key to wrap and unwrap other keys. With the Azure CLI, the role is granted on one key instead of the vault, so the scope joins the vault's resource ID (stored here in `VAULT_ID`) to the key's path:

```bash
--scope "${VAULT_ID}/keys/<your-key-name>"
```